**How to cache a long system prompt with the Claude API C# SDK**

Prompt caching is requested in C# by attaching a `CacheControlEphemeral` object to part of a request. These steps apply it to a system prompt.

1. Switch the system prompt from a string to blocks. The `System` property has the type `MessageCreateParamsSystem?`, a union that holds either a `string` or a `List<TextBlockParam>`. The block form gives you a `CacheControl` property to set. Use the ordinary `TextBlockParam` class, because the SDK has no `SystemTextBlockParam`.

2. Spell out the list type. The implicit conversion into the union works from a concrete `List<TextBlockParam>`, and an array literal does not convert.

3. Add the cache marker. `CacheControlEphemeral` fills in `Type = "ephemeral"` for you.

```csharp
System = new List<TextBlockParam> {
    new() {
        Text = longSystemPrompt,
        CacheControl = new CacheControlEphemeral(),
    },
},
```

4. Optionally pick a time to live. The `Ttl` property accepts `Ttl.Ttl1h` or `Ttl.Ttl5m`, and it may be left unset.

```csharp
CacheControl = new CacheControlEphemeral { Ttl = Ttl.Ttl1h },
```

5. Confirm the result on the response. Two usage fields show the cache activity: `CacheCreationInputTokens` and `CacheReadInputTokens`.

```csharp
Console.WriteLine(response.Usage.CacheCreationInputTokens);
Console.WriteLine(response.Usage.CacheReadInputTokens);
```